An IT administrator at a regional retailer manages who can sign in to what, how traffic moves between systems, and which policies apply to each team. All of it is set up in Azure. A development group wants to add an AI model, and he dreads maintaining a second set of logins and rules.

Claude in Microsoft Foundry, in its hosted on Azure form, is designed to fit that setup. It runs in the customer's Azure environment with the authentication, billing and governance controls that the customer's teams already use. Anthropic describes it as Azure-native: it works with existing Azure identity, networking and governance controls.

In Foundry, the administrator would steer the group toward the option called "hosted on Azure", which Anthropic suggests when running in the customer's Azure environment matters.